Written in Go, a knitting-pattern converter keeps customer uploads in its working folder and a stitch glossary in a separate one. The Claude agent should search the glossary with its file tools and never rewrite it. The developer has been copying the glossary in before each job.

Self-hosted Claude Managed Agents, where tools execute on your own infrastructure, offers two options on the SDK's `AgentToolContext`:

- `AllowedRoots` in Go (`allowed_roots` in Python, `allowedRoots` in TypeScript) adds directories that `read`, `write`, `edit`, `glob` and `grep` may reach beyond the working directory.
- `ReadOnlyRoots` in Go (`read_only_roots`, `readOnlyRoots`) names directories under which `write` and `edit` refuse paths.

Adding the glossary to `AllowedRoots` makes it reachable, and listing it in `ReadOnlyRoots` blocks those two modifying tools. Both options guard the file tools only. The `bash` tool remains unconstrained, so they do not stop a shell command from changing the glossary.